**Q: Do I really have to loop over content blocks to tally web searches? I'm building per-customer cost reports on the Claude Messages API.**

You don't. The response's `usage` object reports the count directly in `usage.server_tool_use.web_search_requests`, next to the token figures:

```json
{
  "usage": {
    "input_tokens": 105,
    "output_tokens": 6039,
    "cache_read_input_tokens": 7123,
    "cache_creation_input_tokens": 7345,
    "server_tool_use": {
      "web_search_requests": 1
    }
  }
}
```

This response used the web search tool once. For a cost report, record that number along with `input_tokens`, `output_tokens`, `cache_read_input_tokens` and `cache_creation_input_tokens`, because web search is charged in addition to token usage.